Continuity is hard for an agent whose work is split into many separate runs, and what it has saved needs to outlast the worker process that starts them. Anthropic's answer for always-on agents is a dedicated store: directories of files mapped onto durable storage, most often a database or an object store. The directory-of-files design is the one used by the Messages API's memory tool and by auto memory in Claude Code. In "Building always-on agents," this primitive is called memory.